**`thinking_dropped` entries for blocks the current model cannot read**

`thinking_dropped` is the entry type the Claude API uses to report a replayed `thinking` block that it left out of a call. When the cause is that the model now serving the request cannot read blocks from the model that produced them, each block gets one entry, provided the preserved-thinking beta header is on:

```
{"type": "thinking_dropped", "reason": "model_binding_mismatch", "path": ...}
```

Claude Fable 5.1 blocks sent to Claude Opus 5 are one example. No diagnosis header comes with these drops; that header belongs to the prefix check, which concerns edited history.